# Pattern Catalog: Three Ways to Specify Language in a Claude Request

Applications on the Claude API tend to need one of three language behaviors. All three rest on the same practice: Claude can detect the target language automatically, but stating the desired input and output languages makes results more reliable. The examples use the Anthropic Python SDK and Claude Opus 5.6.

## Pattern A: One fixed output language

Use this when the product speaks a single language. The `system` parameter carries the rule, so this English question requests a French answer:

```python
import anthropic

client = anthropic.Anthropic()

message = client.messages.create(
    model="claude-opus-5-6",
    max_tokens=1024,
    system="Always respond in French, regardless of the language the user writes in.",
    messages=[{"role": "user", "content": "How do I reset my password?"}],
)

print(message.content)
```

## Pattern B: Language chosen at runtime

When users select a language from a picker, build the selection into the system prompt text and pass the result as `system`. Avoid expecting Claude to infer the selection from the user's message.

```python
chosen = "Japanese"  # value from the picker
system_text = f"Always respond in {chosen}, regardless of the language the user writes in."
```

## Pattern C: Translation between a known pair

Name the language being translated from and the language being translated into. A second sentence can limit the output to the translation itself:

`Translate the user's message from German to Korean. Respond with only the translation.`

## An addition for any pattern

If the output is in the correct language but should read more fluently, prompt Claude to use "idiomatic speech as if it were a native speaker."